`Ctrl+X =` and `Ctrl+X -` are the fallback effort shortcuts in Claude Code for terminals that don't always pass `Shift+Up` and `Shift+Down` through, such as Apple Terminal, Git Bash, and Konsole. The first raises the effort level a step and the second lowers it; release Ctrl before the second key. Should the level still stay put, confirm that your Claude Code version, model and provider meet the shortcuts' requirements, or choose a level with the `/effort` command.